Default Attack Surface Reduction, stage 1 of the attack-surface-analysis skill in Anthropic's Claude Security plugin, has a stated limit: its method covers only the attack surface of the default configuration. The skill acknowledges that "non-default but insecure configurations are also routinely exploited." Its gates, the patches that move unused default-reachable code out of an attacker's reach, do not address those configurations.